**A handler that answers tool calls only after the agent idles**

One event-loop design collects tool calls from a Claude Managed Agents session and responds only once the agent reports that it is idle. Once async tools are in use, that design has a gap: a call may need the client's response while the session sends no idle signal at all, so the loop can leave that call unanswered. The trigger this handler depends on is `session.status_idle`, and with async tools that event alone does not tell the client when it must act.